An on-call operator is asked why an agent could not reach a certain host yesterday, and what it was trying to do at the time. In the openshell-policy quickstart of anthropics/claude-quickstarts, which proves each NVIDIA OpenShell sandbox's network policy against a signed limit, the answer comes from two places.

Policy history is on the sandbox host. `make status` and the ledger file `state/ledger.jsonl` show every decision, grant, promotion, shrink and stop. The directory `state/denied/` holds the connections OpenShell refused, up to 5 MB a session, so that is where he finds the blocked request.

Those files do not record tool calls. The commands the agent ran are in the Claude Managed Agents session's own event stream. The event stream joins to the ledger and the denied-connection files by session id, so he takes the id from one side and looks it up on the other.